**Worked example: placing three computer use workloads on cloud platforms**

A team runs three workloads with the computer use tool, through which Claude controls a desktop by screenshot, mouse and keyboard. It compares four platforms, all through the Messages API.

| Platform | Models with computer use available |
| --- | --- |
| Amazon Bedrock | Claude Opus 5.5, 5, 4.8; Sonnet 5.5, 5; Haiku 5.5; Fable 5.1, 5; Mythos 5.1, 5 |
| Amazon Bedrock (bedrock-runtime) | Claude Opus 5.6, 5.5, 5, 4.8; Sonnet 5.6, 5.5, 5; Haiku 5.5; Fable 5.2, 5.1, 5; Mythos 5.2, 5.1 |
| Claude Platform on AWS | Claude Opus 5.6, 5.5, 5, 4.8; Sonnet 5.6, 5.5, 5; Haiku 5.5; Fable 5.2, 5.1, 5 |
| Microsoft Foundry (hosted on Azure) | Claude Opus 5.5, 5, 4.8; Sonnet 5.6, 5.5, 5; Haiku 5.5 |

**Workload A uses Claude Mythos 5.** Of these four, only Amazon Bedrock lists it. The bedrock-runtime row stops at Mythos 5.1, and neither Claude Platform on AWS nor Azure-hosted Foundry names any Mythos model.

**Workload B uses Claude Sonnet 5.6.** It fits bedrock-runtime, Claude Platform on AWS or Azure-hosted Foundry, but plain Amazon Bedrock does not list it.

**Workload C uses Claude Sonnet 4.6.** Computer use is a beta on this model. Amazon Bedrock limits its beta to Claude Opus 4.7 and Haiku 4.5, and Azure-hosted Foundry limits its beta to Claude Haiku 4.5, so both drop out. That leaves bedrock-runtime and Claude Platform on AWS. The workload must send the `computer-use-2025-11-24` beta, the same one that Claude Opus 4.7, Opus 4.6 and Opus 4.5 require. With Bedrock's InvokeModel API, that value belongs in the request body's `anthropic_beta` array instead of a header.